**Postmortem: one new agent per support ticket**

*What happened.* Our Ruby ticket service uses Claude Managed Agents through the `anthropic` gem. An agent is the stored configuration that a session runs against. The first release called `client.beta.agents.create` inside the handler for each incoming ticket and then started a session with the result. After a week we had one near-identical agent for every ticket.

*Why it happened.* The author had read, correctly, that a session needs an agent that already exists, and satisfied that rule by creating one immediately before each session. The missing piece was that agents are persistent. One creation is enough, and the returned ID serves every later `client.beta.sessions.create` call. In production the create call belongs in setup and never in the request path.

*The fix.* The handler now reads stored IDs and does nothing else before starting a session:

```ruby
session = client.beta.sessions.create(
  agent: ENV.fetch("TICKET_AGENT_ID"),
  environment_id: ENV.fetch("TICKET_ENVIRONMENT_ID")
)
```

A plain ID is a valid `agent` value, as is the hash `{type: "agent", id: agent.id, version: agent.version}`.

*Follow-up.* We moved the agent and environment definitions into files under version control and sync them with `ant apply`, which is the recommended workflow. The `ant` CLI now owns the control plane, meaning creation and updates. Our Ruby code owns the data plane, meaning sessions started with the stored ID.

*Considered and rejected.* A Ruby setup script calling `client.beta.agents.create` and `client.beta.environments.create` would also have kept creation out of the handler. In-code creation is meant for cases where resources must be provisioned programmatically, and our one agent and one environment are known in advance.